Which Python library fits a PDF job depends on the kind of job, according to the `pdf` skill that Anthropic publishes for Claude in its anthropics/skills GitHub repository. Creating a new PDF goes to reportlab. Extracting text or tables from an existing document goes to pdfplumber. Basic operations, meaning merging several PDFs, splitting one apart, reading metadata such as title and author, or rotating a page, go to pypdf.